One shared Claude client serves an entire newsroom tool, and it continues cut-off replies up to three times. The developer, Ama, has two exceptions: the yearly archive digest needs more continuations, and the headline preview should never be continued. She was about to construct two more clients from scratch.

The Anthropic Python SDK handles both cases per call. Her client uses the beta `BetaAutoResumeMiddleware`, which sends follow-up requests for turns that stop early:

```py
client = Anthropic(middleware=[BetaAutoResumeMiddleware(max_resumes=3)])
```

For the digest, she adds another `BetaAutoResumeMiddleware` with a higher `max_resumes` through `client.with_middleware()`. When there is more than one, the last one added applies.

For the headline preview, she passes `resumption={"type": "disabled"}` on that call, which switches automatic resuming off for that request alone.